**Q: I promised my lead trend charts and round-by-round diffs from our Claude API skill eval. We only have `build-report-lite.mjs`. Can it do that?**

It can't. The Claude API skill's lite builder produces one static `report.html` containing a summary per variant (each version of the app under test), a sortable per-case table, and a link to each trace file. The table shows the primary metric per variant, the split, the tags and the prompt. Transcripts are not inlined, and there are no charts.

Trend charts and per-round diffs come only from the full viewer, `build-report.mjs`. So do every metric's score, side-channel columns, and click-through transcripts with rendered tool calls and attachments. That builder is not extracted with the skill and is usually absent. A chart you ask for can be built as an extra page beside the lite report.